**Why a tool cannot be renamed after sec-default checks it**

The name that Claude Code's sec-default mod approves for a new tool is the same name that ends up registered, so a plugin lower in the chain cannot swap it afterwards. Any hook beneath that tries to pass along a different name fails, and the remaining chain carries on without that hook. The guarantee comes from the engine, which pins the tool's name at `tool.register`. Tools registered at an earlier point get a second judgement when `tool.list` runs.